For a test run, the value that fills `authorization_token` in a server configuration for Claude's MCP connector (beta, Messages API) can be an `access_token` copied from a guided OAuth session. The session needs a **Transport type** (**Streamable HTTP** or **SSE**) and the URL of the Model Context Protocol (MCP) server. After that come **Open Auth Settings**, **Quick OAuth Flow** with authorization on the OAuth screen, and **Continue** through **OAuth Flow Progress** up to **Authentication complete**. The guide is the MCP inspector, which requires Node.js:

```bash
npx @modelcontextprotocol/inspector
```